Claude Managed Agents, at its beta launch on April 8, 2026, was operated through the API. Developers used it to create agents, configure containers and run sessions on a fully managed harness for running Claude as an autonomous agent. Every endpoint, without exception, required this beta header:

```
managed-agents-2026-04-01
```